Hana leads a team whose research assistant searches for information over many steps. She has been paying for Claude Opus 4.8 and asks whether a cheaper model could come near its results.

Anthropic offered Claude Sonnet 5 as an answer. In its changelog, Anthropic said that the performance of Sonnet 5 is close to that of Opus 4.8 at a lower price. The announcement came with a chart of agentic search pass rate by cost, which plots how often searches pass against what they cost. In that chart, Sonnet 5 matched Opus 4.8 in some cases.

Hana should keep both qualifiers when she reports this to her team. The overall claim is "close to," and the match in agentic search applied to some cases, not to all of them.